A stream that appears frozen while Claude composes a long document or code block as a tool argument is showing the Claude API's default behavior. Each tool-input parameter is held back and validated first, and only then do its `input_json_delta` events, which carry the input fragments, go out. For large arguments such as file bodies, the silence can run to minutes. The fix is to add `"eager_input_streaming": true` to the definition of that tool, which turns the buffering off. It is the wrong choice if the client cannot cope with invalid JSON.